Some of the hotels using a guest-review reply tool qualify for no-retention handling and some don't. The vendor needs somewhere to send the second group's requests that won't get swept in with the first.

On Claude Models on Google Cloud (Google managed), the answer is a new Google Cloud project. Zero data retention (ZDR) can cover every project linked to a company and can't be undone by the company, so requests that shouldn't get it need their own project. That applies here when ineligible hotels use models covered by the Platform Zero Data Retention terms.

The vendor works in this order:

1. Create the new project.
2. Set it up to meet the 30-day data retention requirement of the models it uses.
3. Ask the Anthropic account team to keep ZDR off that project.
4. Link the project in the Verification Portal only after the account team confirms.